A team building an invoice-reconciliation agent keeps a spreadsheet that ranks Claude models by price per million tokens and always picks the cheapest row. The monthly bill still comes in higher than the spreadsheet predicts, because many invoices need a second pass.

On Claude Platform, the unit for comparing models is cost per completed task, since failed attempts are billed just like successful ones. The team should run each candidate on its own invoice traffic, total the spend including the failures, and divide by the number of invoices reconciled correctly.

The candidate list should also include a stronger model at a lower effort level, the setting that trades cost against intelligence within one model. Claude Opus 5.5 at `low` belongs in the same test as Claude Sonnet 5.5 at its default, with both priced per reconciled invoice.